A developer building a tabletop-game narrator wants to try new Claude functionality early. She knows the header value that switches it on, but her code calls `client.messages.create` and she isn't sure where the value belongs.

On Claude Platform these are beta features, which let developers try new functionality and give early feedback. The Anthropic Python SDK exposes most of them through the client's `beta` property. She changes the call to `client.beta.messages.create` and adds the feature's beta header value to the `betas` field. With context editing as the example beta:

```python
from anthropic import Anthropic

client = Anthropic()
response = client.beta.messages.create(
    model="claude-opus-5-6",
    max_tokens=1024,
    messages=[{"role": "user", "content": "Describe the tavern."}],
    betas=["context-management-2025-06-27"],
)
```

To enable a different beta feature, she puts that feature's own header value in the list.